Orchestration with Claude Fable 5.2 puts the model in charge of planning while other models do delegated work as subagents. Early testers reported good results with this arrangement, and delegation can speed up work that runs well in parallel. The drawback is cost: subagents can account for a large part of what a session costs. Check which model the subagents use by default.